When Anthropic terminates the inner TLS session of a tunnel, it verifies the server certificate that belongs to the gateway. The certificate authority used for that verification is the public CA certificate registered on the tunnel. Registration happens in the Claude API's Tunnels API, currently a research preview, by calling the Create Tunnel Certificate endpoint.